The portfolio skill in the ip-legal plugin of Anthropic's claude-for-legal repository tells non-lawyers where to find a licensed attorney, solicitor, barrister or other authorised legal professional. It names the professional regulator's referral service as the fastest starting point. In the US that is the state bar; in England & Wales, the SRA or Bar Standards Board; in Scotland, Northern Ireland, Ireland, Canada or Australia, the Law Society; and elsewhere, the jurisdiction's equivalent.